**Our tuned Claude config scored lower on fresh data than it did during the search. Did we break something?**

Probably not, since shrinkage from train to holdout is expected. The split whose score picked the winner each round is a selection set, even if it is labeled "test". Winners were chosen on that data, so their scores there overstate the gain, and several selections in sequence overstate the combined win.

That is why a cost-reduction search pre-registers confirm runs and takes its headline number from them instead of from the per-round selection scores. Report the confirm result, and judge it against the adoption gates registered before round 1: quality band, cost margin and mechanism.